`system`, `tools` and `messages` are the only request parameters inside the Claude API's preserved-thinking conversation check, which validates replayed `thinking` blocks on models such as Claude Opus 5.5; parameters outside those three are ignored, though a separate model check decides whether the current model can read a block. The prefix comparison also skips the thinking blocks themselves and overlooks one turn split into several messages. Thinking blocks still have their own rule: those kept must be a contiguous window of the original sequence.